Forced tool use, where `tool_choice` requires Claude to call a tool, removes thinking from that Claude Messages API response. Adaptive thinking normally lets Claude decide whether to reason before the first call in a tool loop. With a forced call, the response begins with the call itself and includes no thinking. Forcing also isn't accepted everywhere, since some models reject forced tool use.